Redaction in Claude Managed Agents memory stores (public beta) scrubs the content out of a single memory version, the immutable snapshot that each change to a stored text file leaves behind. Its intended uses are leaked secrets, PII and user-deletion requests. In the Python SDK the call identifies its target by version ID, a `memver_...` value, and names the store with a keyword argument:

```python
client.beta.memory_stores.memory_versions.redact(version_id, memory_store_id=store.id)
```

The SDK adds the `agent-memory-2026-07-22` beta header to this call automatically.